At the start of research for a market or product, Automations.app's Keyword Research Skills plugin for Claude has a skill for finding keyword ideas. Seed topics, customer language, first-party query exports and authorized keyword data are the material it works from, as the Claude marketplace listing describes it. The skill's name is `keyword-discovery`.